**Q: I'm putting a Zoom Virtual Agent on a website and heard there's a Claude plugin that knows about Zoom. Does it cover how the web side starts up and what events it has?**

Yes. The Zoom plugin, a partner-built Claude plugin in the anthropics/knowledge-work-plugins GitHub repository, is meant for planning, building and debugging Zoom integrations. It includes a virtual-agent skill, and that skill has a web reference page titled "Lifecycle and Events (Web)" for Zoom Virtual Agent. The file lives here:

```
partner-built/zoom-plugin/skills/virtual-agent/web/concepts/lifecycle-and-events.md
```

The page has three parts: a six-step lifecycle that runs from script injection to teardown, a list of six events, and a list of eight methods.